**`pollIntervalMs` on an MCP `Task`**

`pollIntervalMs` is an optional field of the `Task` object in the Model Context Protocol Tasks extension, defined in SEP-2663 (created 2026-04-27). It gives the suggested polling interval in integer milliseconds. Clients SHOULD honor the value to avoid overwhelming the server, and it MAY change over the lifetime of a task. SEP-2663 is kept as a Final historical record, and the current specification is authoritative.

```typescript
pollIntervalMs?: number;
```